Custom tools that echo their input can make a URL fetchable by `web_fetch` in Claude Managed Agents (beta). In a multiagent session, another agent's URL counts only if it reached that agent through an accepted source, and a direct custom tool call's result is one even when Claude wrote its text. With async tools, Claude calls custom tools from scripts, so the URL can count only after Claude reads that the script ended and then writes the whole URL in a message or later script. A result marked `is_error: true` is excluded.